**Which Haiku model became the default on the Anthropic API in October 2026**

A 1M context and a listed price of $0.10/$0.50 per million tokens (Mtok) describe the model that took over as the Anthropic API's default Haiku with Claude Code 2.1.293, dated October 7, 2026. Long prompts were priced differently: past 100K, the rate rose to $0.50/$2.50 per Mtok. That model was Claude Haiku 5.5, identified as `claude-haiku-5-5`.